A structural biologist has just brought his projects and files over from a standalone research app into Claude. He had linked the app to his lab's workstation and to the university cluster, and he assumes those links came along too.

That assumption needs correcting. When Anthropic announced on December 15, 2026 that Claude Science was moving from a standalone app into Claude on web and desktop, it told users: "If you connected lab machines or clusters, you’ll need to set them up again". The move at claude.ai/move-claude-science handles projects, chats, files, and project memory. Connections to lab machines and clusters are a separate step, so the biologist has to set up both the workstation and the cluster again before running analyses or GPU jobs on them from Claude Science in Claude.